**Are Claude structured outputs limited to Anthropic's own API?**

*My team assumed schema-constrained JSON from Claude was a first-party beta, so we ruled it out for our cloud deployment. Still true?*

That assumption is wrong on both counts. Structured outputs, the feature that constrains Claude's output to a JSON schema, have stable status, and they are stable on each of these platforms:

- Claude API
- Amazon Bedrock, including Amazon Bedrock (bedrock-runtime)
- Claude Platform on AWS
- Claude Models on Google Cloud, in both the Anthropic managed and the Google managed offering
- Microsoft Foundry

If your deployment runs on any of those, the feature isn't in beta there.